The Google Drive connector for Claude is built and run by Google. It is the link that lets Claude search a Drive and read the files in it. Every person who uses the connector signs in with their own Google account, and that account sets the boundary of Claude's access: Claude can reach only the files that the signed-in account is able to open.